It is Friday evening, and Dana, the on-call engineer at a ticketing company, learns that the afternoon's prompt edit is misrouting requests. In her last job, undoing such an edit meant a revert PR, a CI run and a deployment.

Her agent runs on Managed Agents, where prompts are kept server-side and every `agents.update` produces a new immutable version. The earlier version is still on the server, so a rollback needs no deploy. Callers go back to passing the old version number when they open a session. In the Anthropic Python SDK's beta namespace:

```python
session = client.beta.sessions.create(
    agent={"type": "agent", "id": AGENT_ID, "version": 1},
    environment_id=ENV_ID,
)
```

`AGENT_ID` and `ENV_ID` are the IDs of her agent and its environment. Dana has to use this object form: a plain string such as `agent=AGENT_ID` resolves to the latest version, which is the faulty one.